**The final user text message in a weather tool conversation**

The last message in this Claude API request is the one that triggers removal of both thinking blocks:

```text
User:      What's the weather in Paris?
Assistant: [thinking 1] [tool_use]
User:      [tool_result, cache breakpoint]
Assistant: [thinking 2] [text]
User:      [text, cache breakpoint]
```

It is text rather than a tool result, so a model that strips earlier thinking discards `thinking 1` and `thinking 2`, the reasoning behind the tool call and the answer. Claude Haiku 4.5 does this by default. So do Claude Sonnet 4.5, Claude Opus 4.1, Claude Opus 4 and Claude Sonnet 4 on platforms that still serve them.